Two signals follow the permanent attachment of an AWS KMS key to a Claude Platform workspace, and they come from different places. Anthropic's calls to the key show up in your cloud provider's audit log, but only once the key takes effect. The other signal is in the Claude Console, right after you confirm the customer-managed encryption key (CMEK) attachment, where the text reads **Workspace settings updated.**